**`slack_team_id` and `slack_channel_id`**

`slack_team_id` and `slack_channel_id` hold Slack's own IDs on the Activity Feed event `ccr_agent_slack_binding_created`, with `slack_channel_id` empty for a workspace. They matter because Claude Tag events identify a channel or workspace by an agent ID prefixed `cagt_`, which no response of the Claude Tag API (beta, Claude Enterprise only) contains. The mapping works only if the feed recorded that binding event.